**Default storage limits for a Claude artifact**

The default storage limit for a Claude artifact has two parts: 100 MB of data and 25,000 documents, where a document is a saved record. Whichever the artifact reaches first is the one that caps it. Artifact storage, which keeps data between sessions, comes with Pro, Max, Ultra, Team, and Enterprise plans on Claude on the web and Claude Desktop. Legacy artifacts, made in a chat before September 16, 2026, have a different limit of 20 MB, text only.